A junior banker has been asked for a short profile of a software company that a client might buy, and the managing director wants it for a pitch meeting, not a stock recommendation. The tear-sheet skill in S&P Global's partner-built plugin, in the GitHub repository anthropics/financial-services, includes an Investment Banking / M&A tear sheet reference for this purpose. It describes a company profile for transaction context: a potential target, an acquirer or a company for pitchbook inclusion. The emphasis falls on strategic positioning, segment detail, business relationships and M&A activity, and valuation is framed in transaction multiples rather than as an investment thesis. The default length is 1-2 pages, because IB company profiles routinely spill to a second page, especially when segment and M&A data is rich. The plugin's README warns that generated outputs are not guaranteed to be correct and should always be verified.